**Q: Migration's finished. I can close every host we opened for the claude.ai import wizard now, right?**

Not necessarily. After a move to Claude Desktop on 3P (the desktop app on a third-party inference provider), the answer depends on how you deliver settings.

If you use the Enterprise Admin Console, claude.ai, hcaptcha.com, *.hcaptcha.com, and api.anthropic.com stay required for it. Of the five import hosts, only storage.googleapis.com isn't required for the console.

With MDM or a bootstrap server, auto-updates and other features can also use claude.ai and api.anthropic.com. Check the Telemetry and egress documentation before you close those two.